The moderation dashboard for a gaming forum groups declined Claude API requests by reason. Its author matched keywords in the human-readable reason text, threw an exception on any label missing from his list, and marked blank reasons as "pending" in the hope of filling them in later.

All three habits conflict with how `stop_details`, the object attached to a Messages API refusal, is designed. Its `explanation` field is meant for display, so the dashboard can show it but should never parse it. Its `category` field is the one for code, and that code should accept values it doesn't recognize instead of crashing.

When a refusal maps to no named category, `category` and `explanation` are both `null`. That `null` is final and no later value replaces it, so the dashboard needs an "uncategorized" group in place of "pending".